**Which parameter makes the session stream include subagent previews?**

*I expected the Managed Agents session stream to aggregate live text from all my workers. I pass `event_deltas[]` and only see the coordinator.*

No parameter does that. Live previews, the text deltas streamed while the model generates, are thread-scoped in Claude Managed Agents (beta). The session-level stream previews only the primary thread, whatever you pass to it. A child thread's previews are delivered on that child's stream alone and are never cross-posted to the session stream.

To watch a worker live, open its own thread stream with the opt-in, filling in the session id and thread id:

```
GET /v1/sessions/{sid}/threads/{tid}/stream?event_deltas%5B%5D=agent.message
```

Watching several workers means opening one such stream for each of their threads.